**When the Analytics API doesn't accept a tenant usage key**

A wrong or revoked key can't read tenant-wide usage and estimated cost in Claude for Government. The first step is to check the tenant usage key (beta) that the script sends. If it can't be used, a tenant administrator creates another in **Settings > Admin API keys** and copies it before clicking **Done**, since it's displayed in full a single time. This problem shows up as status 401 with the message `invalid or revoked admin API key`.